Priya runs a small internal server that hands out settings to every laptop running Claude Desktop on third-party (3P), the deployment that uses the organization's configured inference provider. She never wrote anything about telemetry in the server's response and assumed crash reports were going to Anthropic, because `disableEssentialTelemetry` defaults to `false`.

Her server is a bootstrap server, and with one the default is reversed. Essential telemetry (crash, error, and performance reports) and non-essential telemetry (product analytics) are each off unless the server's response sets that category's key to `false`.

To send crash reports, Priya has the response set `disableEssentialTelemetry` to `false`. To send product analytics as well, she also sets `disableNonessentialTelemetry` to `false`. Both keys must be `false` for analytics, because `disableEssentialTelemetry` set to `true` stops product analytics too. A key that the response omits counts as `true`.